**Does a config push count as editing history? We only changed two tool descriptions for our Claude agent.**

For conversations in progress, yes. A Claude `thinking` block's signature records the conversation before it, and the prefix check on replay requires that record to be unchanged. New `system` or `tools` content is a change in every conversation already running.

Version the configuration per conversation. New conversations start on the new tool descriptions, while each running one keeps receiving the `system` and `tools` of its last successful request.

Two kinds of change skip that rule and reach running conversations as well. Safety changes arrive as an appended `tool_removal` block or system message. Secrets, injected text or personal data that must be deleted get removed outright, along with all of that conversation's thinking blocks.